An instructional designer at a training company wants trainees to work on a shared exercise while they sit in a Zoom call, without leaving the Zoom window. He also wonders whether the same tool could show up in webinars.

The Zoom Apps SDK skill in the partner-built Zoom plugin, part of Anthropic's knowledge-work-plugins repository on GitHub, points to Zoom Apps (the Apps SDK) for this. Its guidance is to use Zoom Apps for a web app that runs inside the Zoom client, and it lists what that covers:

- the in-meeting panel
- the main client
- webinar contexts
- the Layers API (immersive / camera mode)
- collaborate mode (shared state)

Collaborate mode, with its shared state, matches the group exercise, and webinar contexts are on the list too. The deciding condition is that the app lives inside the Zoom client.